**A teammate metaphor that hits a banned name**

An event-planning suite pitches its new agent as a colleague who chases venue quotes and updates the run sheet. To capture that idea, the product manager drafts the tab title "Claude Cowork". When an engineer notes that this is the name of an Anthropic product, the draft changes to "Claude Cowork Agent".

Adding a word does not solve it. For partners building on Claude Managed Agents (beta), the branding guidelines list both "Claude Cowork" and "Claude Cowork Agent" as not allowed, and a partner's product should not appear to be Claude Cowork.

An allowed wording close to the draft is "Claude Agent". If the suite's helper already has a name, "{YourAgentName} Powered by Claude" works as well. The team may also title the tab without mentioning Claude, because Claude branding is optional.